**Q: Key is in `.env` as `ANTHROPIC_API_KEY`. Packages installed. How do I get a working client in Python?**

Load the environment variables first, then create the client:

```python
from dotenv import load_dotenv
load_dotenv()

from anthropic import Anthropic

client = Anthropic()
```

`load_dotenv()` comes from the `python-dotenv` package and loads the contents of your `.env` file, which sits beside the notebook, as environment variables. `Anthropic()` comes from the Anthropic Python SDK and builds the API client, the object through which you send requests to Claude with `client.messages.create()`. Notice that the key itself appears nowhere in this code. This is the setup that the Claude Academy course "Building with the Claude API" uses, with the SDK installed as `anthropic<1`.